You don't have to finish building everything before getting the terms. They can be obtained while two pieces of setup are still in progress: an organization that carries your customers' Claude traffic (your own usage may need a separate one), and a user profile ID sent on requests for the customers who get the offer, which involves creating user profiles and attributing requests. You also need an admin who is able to accept the terms. These three things are the requirements for offering zero data retention (ZDR) to end customers.